**Glossary: Terms in the Gradial and Claude Opus 4.7 Case Study**

Gradial is an enterprise marketing execution platform. These terms appear in Anthropic's account of how it uses Claude.

**Execution harness.** The larger system that Gradial's team built around Claude. It has four named parts, listed next.

**Orchestration engine.** The part that decomposes marketing jobs into subtasks and routes them to the best model.

**Knowledge graph.** The store of each customer's brand and workflow context.

**Integration connectors and skills.** The harness's links to enterprise marketing systems.

**Governance layers.** The checks applied to every output.

**Context window.** The amount of material a model can take in at once, measured in tokens. In Gradial's testing, a 1-million-token window with maintained reasoning quality was one of two capabilities that separated the Claude models current at the time from the other models tested.

**Compaction.** Shrinking input so that it fits. Doug Tallmadge, Gradial's co-founder and CEO, said output quality went up measurably when a full brand guideline document, a page's complete component structure and detailed authoring instructions could be supplied without compressing or chunking. His summary was, "Less compaction means fewer lost constraints."

**Claude Code.** Within Gradial, the tool that shifted how the engineering team works.

**Cowork.** The tool that brought the same capability to the rest of Gradial's organization. The sales and marketing teams took up Claude for everything from understanding product issues to tracking a rapidly growing customer base.

**"Force multiplier."** Tallmadge's phrase for having that kind of capability across every team while the company was scaling quickly.